A board-game publisher has Claude write rulebooks into a custom `save_rulebook` tool, and designers want to read the rules while they are being written. Fine-grained tool streaming on the Claude API does this by delivering a tool's input without server-side buffering. It needs two settings together: streaming enabled on the request, and `eager_input_streaming` set to true on each user-defined tool that needs it. In the Python SDK, send the request with `client.messages.stream(...)` and define the tool like this:

```python
{
    "name": "save_rulebook",
    "description": "Save a rulebook",
    "eager_input_streaming": True,
    "input_schema": {
        "type": "object",
        "properties": {"text": {"type": "string"}},
        "required": ["text"],
    },
}
```

A second tool that also needs live delivery must carry the field itself. Input sent this way skips server-side JSON validation, so the publisher's client may receive partial or invalid JSON and has to guard its parse.